`ccr_session_deleted` is the activity under which a Claude Tag session deletion made through the Compliance API can appear in an organization's audit log. That log is itself read through the Compliance API. The activity isn't guaranteed, so if none is found, the session can still have been deleted. The endpoint that deletes sessions is in beta and requires the Enterprise plan with the Compliance API enabled.